# FAQ: API keys, access tokens and admins in a Claude Console organization

**Can an API key still invite members to a Claude Console organization?**
Not by default. On January 7, 2027, API keys lost the default ability to perform sensitive actions in a Claude Console organization, and inviting members is one such action. An access token is the credential to use for these actions instead.

**Our invite script uses an API key and never broke. Why?**
A setting that lets API keys perform sensitive actions may be on. Anthropic enabled it on January 7, 2027 for most organizations whose keys had recently performed such actions, so that existing scripts would keep working. "Most" is not "all", so its state is something to look up and not assume.

**Is it harmless to leave that setting on?**
An admin should review it, because it grants more than invitations. The same setting also lets API keys manage admins.

**Could the Admin API always change admins?**
No. The Admin API became able to manage admins in most Claude Console organizations on January 7, 2027. Before that, a request to remove an admin or to change an admin's role failed. Such a request can now succeed. If a script copies your member list from another system, inspect what it sends for the people who are admins.

**Where are changes like these announced?**
They appear in the Claude Platform release notes, which run newest first and cover the Claude API, the client SDKs and the Claude Console. Two products are tracked elsewhere. Claude Apps have their own release notes in the Claude Help Center, and Claude Code records its updates in the CHANGELOG.md of the `anthropics/claude-code` repository on GitHub.